A real-estate listing tool asks Claude to describe property photos and summarize floor-plan PDFs. The files already sit at web addresses, yet the developer's code downloads each one, converts it to base64 text and embeds it in the request.

That conversion step is optional. Since February 27, 2025, the Messages API of the Claude API supports URL source blocks for images and PDFs. A URL source block references the file directly through its URL instead of carrying base64-encoded data.

For the listing tool, the change covers both file types: each photo and each floor plan can be passed by its address, and the download-and-encode code can go. The Vision and PDF support pages of the Claude documentation give the details for each type.